Inviting a new staff member to a Claude organization on a Team or Enterprise plan, or removing one, is work for someone with the Admin role. Changing the organization settings that Claude Academy's nonprofit AI use policy tutorial configures is beyond an Admin and calls for an Owner. Staff who simply work with Claude, with a view limited to their own chats plus whatever colleagues share, hold the User role.